One of the people with final say over the technical direction of the Model Context Protocol (MCP) is taking on a demanding new job. She expects to miss votes and meetings for most of a year and is tempted to step back quietly until things calm down.

As a Core Maintainer, she is expected to do otherwise. SEP-2148, the MCP Contributor Ladder (a Final process proposal created 2026-01-15), says that Core Maintainers should proactively communicate reduced availability, given the trust and visibility of the role. She should tell the project before she goes quiet.

The inactivity rule sets the threshold. A Core Maintainer with no participation in governance or technical decisions for 6 months may be moved to emeritus status, the standing for inactive role holders. That move follows a review by the Lead Maintainers, who hold ultimate authority over the project.